**Q: In the Cloudflare Worker demo from claude-quickstarts, I figured each webhook delivery just handles one work item. Is that how `src/index.ts` behaves?**

No, a delivery makes the Worker drain the queue. In this self-hosted sandbox demo in anthropics/claude-quickstarts, `src/index.ts` is the Worker, and it first screens the request: it accepts POST only, caps the body at 1 MiB, and checks the signature. After that it polls the environment's work queue and acks what it gets, repeating until the queue is empty, with a limit of 25 items at most. Along the way it skips any work item whose environment is wrong or whose ID has the wrong shape.